Porting Claude Managed Agents (beta) code from an SDK to raw HTTP calls for care when it streams one subagent's thread over SSE. Go code calls `client.Beta.Sessions.Threads.Events.StreamEvents`, and Python or TypeScript code calls `client.beta.sessions.threads.events.stream`. The word `events` in those names must be dropped from the URL, which is `GET /v1/sessions/{session_id}/threads/{thread_id}/stream`. The operation behind all three forms is StreamThreadEvents.